**`speed` and `usage.speed` in the Anthropic C# SDK**

`speed` is a parameter for Messages in the Claude API, and `usage.speed` is a field of the same name inside the `usage` object. The Anthropic C# SDK added both to Messages in a single release, version 12.58.0, dated 2026-10-15. A C# project on an earlier release, such as 12.57.0, predates the SDK's support for the pair.